How far does removing an upload reach when Claude carried on working with it remotely? A developer at a map-making studio asks this about an outdated coastline dataset. A cartographer attached it to a chat in the unified Claude experience on Claude Enterprise, and the chat continued in a session in the cloud.

The Compliance API's Delete file endpoint does not delete the copy of the file inside that session. Deleting the chat goes further: `DELETE /v1/compliance/apps/chats/{claude_chat_id}` also deletes the sessions that were started for the chat. It stops one level down, though. Sessions that those sessions started are not deleted.

To clear the session holding the dataset, the developer deletes the chat, and the studio's tool should not report that nested sessions went with it. Both calls require `delete:compliance_user_data` on a Compliance Access Key, and neither can be undone.